`coworkVmDiskSizeGB` sets the size of each user's disk for Cowork's working files in third-party (3P) deployments of Claude Desktop. It was added in v19.9903.0 (2026-12-10), accepts 10 to 100 GB, and falls back to 10 when unset. A disk that already exists keeps its files. It grows at the next start, provided the computer has 5 GB free.